Under deadline on a construction-scheduling assistant, a developer gets tired of the proxy rejecting an upstream address. A teammate suggests allowing every address in production so that the log message goes away.

That shortcut means putting `0.0.0.0/0` in `upstream.allowed_ips`, and for MCP tunnels on Claude Platform (research preview) it should be avoided outside of local testing. The proxy limits which addresses it dials as protection against server-side request forgery (SSRF), and `0.0.0.0/0` disables that protection entirely.

The better route starts from the message itself: `IP validation failed: <ip> is not a private address` names the rejected address. If that address is the legitimate upstream MCP server, the developer adds the narrowest CIDR covering it to `upstream.allowed_ips`. The list replaces the RFC1918 default of `10.0.0.0/8`, `172.16.0.0/12` and `192.168.0.0/16`, so whichever of those ranges other upstream servers use must be included as well.